How quickly should a busy service switch its Messages API calls to `claude-opus-5-6`? On the Claude API, the answer for heavy traffic is to move it gradually. A service that currently sends a large load to Claude Opus 4.8, Claude Opus 5.5, Claude Sonnet 5 or any other starting model should plan the cutover to Claude Opus 5.6 as a staged shift of that load.